A travel agency's PHP site streams day-by-day itineraries from Claude and emails them to customers. One customer received a seven-day trip that stopped at day four, and nothing was logged. With the Claude API PHP SDK, a server that closes the connection in mid-stream ends the stream with no error. Finishing the loop doesn't prove the reply is whole, so track whether a `message_stop` event arrived and send the email only if it did.

A drop can also raise the HTTP client's own exception. With Guzzle 7, a connection reset raises PHP's `\RuntimeException`. Neither `APIConnectionException` nor the broad `APIException` covers a dropped stream, so handle the HTTP client's exception separately, in addition to the `message_stop` check.